**A paused session that refuses a new cap**

One cause of a paused session rejecting budget changes is that its usage now includes a model without a list price. Claude Managed Agents (beta) enforces session budgets by pricing consumption at public list rates, so such usage leaves it unable to measure the spend. The way to resume is to remove the budget with a session update passing `"budget": null`; removal is one-way, so that session cannot be capped again. The pause itself can be reported with a `stop_reason` of `budget_reached`.